**`sessions.create()` as the checkpoint for mounts in Claude Managed Agents**

`sessions.create()` resolves the resources attached to a Claude Managed Agents session, such as mounted files or a `github_repository` mount. This makes the call the place where a misconfigured mount surfaces. The problem appears before any tokens are used, so runtime code should expect mount problems at creation. Resolution is not provisioning: the call does not itself provision the sandbox.